**Why a Claude Code rule copied from the transcript may not match**

Copying a tool's label out of the Claude Code transcript or permission dialog can produce a rule that doesn't match. Writing `Stop Task` fails this way, and if it is a deny or ask rule, Claude Code says so in a warning at startup. Hook matchers ignore labels just as permission rules do. The fix is to use the tool's canonical name, which for this tool is `TaskStop`.